**Questions and answers: thinking, effort and knowledge across Claude models**

*What kind of thinking does Claude Opus 4.7 use?*
Opus 4.7 uses adaptive thinking. The model itself determines how much thinking a request gets, and the developer influences that through the effort parameter. If effort is not set on the Claude API, Opus 4.7 uses `high`.

*Is that the same as extended thinking?*
No. Extended thinking refers to the manual mode on earlier models, controlled with `budget_tokens`.

*Which current model has the same default effort as Opus 4.7?*
Claude Fable 5.2 also defaults to `high`, and its adaptive thinking is always on. It costs $8 per million input tokens and $40 per million output tokens.

*Which lower-priced current models default to `medium`?*
Claude Sonnet 5.6 does, with always-on adaptive thinking, at $2 for input and $10 for output per million tokens. Claude Haiku 5.5 does too. It supports adaptive thinking and is priced from $0.10 for input and $0.50 for output per million tokens.

*Do these models differ in size limits?*
Fable 5.2, Sonnet 5.6 and Haiku 5.5 all have 1M tokens of context and a 128K-token output maximum on the synchronous Messages API.

*How recent is each model's knowledge?*
A reliable knowledge cutoff marks the date through which knowledge is most extensive and reliable. Opus 4.7 has January 2026 for this date and for its training data cutoff. Fable 5.2 and Haiku 5.5 reach June 2026, and Sonnet 5.6 reaches October 2026.